The `seurat_v3` flavor of scanpy's `sc.pp.highly_variable_genes`, combined with a `batch_key`, is what the scvi-tools skill in Anthropic's Bio-Research plugin recommends for multi-batch data. Its data preparation reference runs the call on raw counts from the `counts` layer of the AnnData object, and the call selects genes that are variable across batches.

```python
sc.pp.highly_variable_genes(
    adata,
    n_top_genes=2000,
    flavor="seurat_v3",
    batch_key="batch",
    layer="counts"
)
```